# Interview practice: "Would you recommend Claude Fable 5.1 for this project?"

A candidate is asked to assess the model for a research assistant that reads large document sets. A strong answer covers four areas.

**Fit.** "Claude Fable 5.1, model ID `claude-fable-5-1`, launched on September 1, 2026 as the successor to Claude Fable 5 for long-running agentic coding, knowledge work, and research. Claude Mythos 5.1 (`claude-mythos-5-1`) launched alongside it, but for Project Glasswing participants."

**Capacity and reach.** "Both models came with a 1M token context window by default, up to 128k output tokens, and adaptive thinking that is always on. Claude Fable 5.1 was offered through the Claude API, Claude in Amazon Bedrock, Claude Platform on AWS, Claude Models on Google Cloud (Google managed), and Claude in Microsoft Foundry."

**Cost.** "Input and output stayed at Claude Fable 5's $10 / $50 USD per MTok. Cache writes were untouched. The change was in prompt cache reads, which fell to $0.25 USD per million tokens, 0.025x the base input price. I would not reuse that number for another model, because cache read pricing varies by model."

**Conditions.** "As with Claude Fable 5, both models require 30-day data retention. Zero data retention is not available for them unless Anthropic expressly authorizes it. Their text also carries Anthropic's text watermark. If the assistant produces supported image, video, or audio files with the code execution tool, those carry C2PA Content Credentials when retrieved through the Files API on the Claude API. Neither kind of marking calls for changes to requests or response handling."

A weaker answer quotes the context window and price but omits the retention requirement.